One deployment script installs a log-analysis product into whichever cloud a customer prefers, and it hard-codes Claude Mythos 5.2. The developer wants the model to reason on puzzling logs and move quickly on routine ones, wherever it runs.

Adaptive thinking gives that behavior, with Claude deciding per request whether to think. Which Claude Mythos versions are listed for it depends on the platform:

| Platform | Claude Mythos versions |
| --- | --- |
| Claude API | 5.2, 5.1, 5 and Preview |
| Claude Models on Google Cloud (Anthropic managed) | 5.2, 5.1 and 5 |
| Amazon Bedrock (bedrock-runtime) | 5.2 and 5.1 |
| Amazon Bedrock | 5.1 and 5 |
| Claude Platform on AWS | None |

Claude Mythos 5.2 is absent from Amazon Bedrock and Claude Platform on AWS, so the script should choose per platform. Claude Mythos 5.1 covers the first four rows. Claude Platform on AWS needs another family, such as Claude Opus 5.6.